**Disk or download: same encoding step?**

*Some PDFs are local, some I fetch over HTTP myself. Python, Claude Messages API. Two code paths?*

Only the step that obtains the bytes differs. Both cases then run `base64.standard_b64encode(...)` and `.decode("utf-8")` to produce the string for the `data` field of a base64 `document` block:

```python
import base64
import httpx2

# Local file, opened in binary mode
with open("document.pdf", "rb") as f:
    pdf_data = base64.standard_b64encode(f.read()).decode("utf-8")

# Downloaded file
pdf_url = "https://assets.anthropic.com/m/1cd9d098ac3e6467/original/Claude-3-Model-Card-October-Addendum.pdf"
pdf_data = base64.standard_b64encode(
    httpx2.get(pdf_url, follow_redirects=True).content
).decode("utf-8")
```

Whichever branch produced it, `pdf_data` goes into `{"type": "document", "source": {"type": "base64", "media_type": "application/pdf", "data": pdf_data}}`, which is a content block in the user message that you send to Claude.